An engineer maintaining a library-catalog assistant runs self-hosted Claude Managed Agents on Docker Compose. She has edited the mail settings and needs to bring the server back up, but her everyday shell exports an API key and a proxy address.

She opens a clean terminal with no `ANTHROPIC_`, `CMA_`, `SSL_CERT_` or proxy variables set. She also uses the same `COMPOSE_FILE` value or `-f` options that started the stack. Then she recreates the server container and checks its state:

```bash
docker compose up -d --force-recreate cma-server
docker compose ps cma-server
```

The second command should show `healthy`. If it doesn't, the logs of the `migrate` and `cma-server` services are the place to look:

```bash
docker compose logs migrate cma-server
```

A restart fails any risk detection check that is running.